# Claude Duet on a Mac: the app or claude.ai/duet?

Someone on a Mac can reach Claude Duet through the desktop app, Claude Duet for Mac, or on the web at claude.ai/duet. The account, chats, and tasks are the same in the app, on the web, and on the phone. The app gives Claude Duet its own window. These questions settle which to use.

**Does the Mac qualify?** The app needs Apple silicon and macOS 26.5 or later. Any other Mac uses claude.ai/duet.

**Is the plan covered?** Pro, Max, Ultra, and Team plans include the Mac app, and Enterprise plans have it in the private beta. Team and Enterprise members need Claude Duet to be on for their organization. The user must also be in a country where Claude Duet is available.

**Can sign-in finish in the app?** Two cases point to the web. If the Mac uses Reduced Security on macOS 27 and sign-in fails, use claude.ai/duet. If the organization requires a specific browser for single sign-on, the app may not complete sign-in, and claude.ai/duet is the route for now.

**Is the goal a purchase?** Buying a plan or usage credits happens on the web. The Mac app doesn't sell them and opens claude.ai instead.

**Is the goal to look up a person in the Mac's contacts?** That isn't a reason to install the app, because it can't do this yet.